**Which ID field do I read under `default` or `slack_default` in the `sources` of the `anthropic_beta_claude_tag_slack_workspaces` Terraform data source?**

There is none to read. In this data source of the Anthropic Terraform provider, `sources` names the settings level that each Claude Tag setting comes from. Under both `items.sources.enabled` and `items.sources.environment_id`, the nested schemas for the `default` and `slack_default` levels list no attributes of their own.

The other four levels do carry fields. `slack_channel` and `slack_parent_channel` each hold a `slack_channel_id` starting with `slch_`, and `slack_workspace` holds a `slack_workspace_id` starting with `slws_`. The `slack_grid_channel` level holds a `slack` attribute with Slack's own channel and workspace identifiers.